# Lookup guide: from an HTTP request to its beta method in the Anthropic Rust SDK

Given an HTTP verb and path, this guide identifies the Rust SDK method under `client.beta()` that issues it and the type that the awaited call returns.

**Paths starting with `/v1/agents`** belong to Managed Agents agents, at `client.beta().agents()`. A `POST` to the bare path is `create(AgentCreateParams)`, and a `GET` to it is `list(AgentListParams)`, which returns `Page<BetaManagedAgentsAgent>`. On `/v1/agents/{agent_id}`, `GET` is `retrieve(AgentRetrieveParams)` and `POST` is `update(AgentUpdateParams)`. Create, retrieve and update each return `BetaManagedAgentsAgent`.

**`GET /v1/agents/{agent_id}/versions`** comes from `client.beta().agents().versions().list(VersionListParams)`, the only method on that resource. Its page holds the agent type itself: `Page<BetaManagedAgentsAgent>`.

**`POST /v1/sessions/{session_id}/events`** means that events are being sent to a Managed Agents session. The method is `client.beta().sessions().events().send(EventSendParams)`, and the result is `BetaManagedAgentsSendSessionEvents`.

**A `POST` to a suffix under `/v1/environments/{environment_id}/work/{work_id}`** is an action on a self-hosted work item, made through `client.beta().environments().work()`. The last path segment matches the method name:

| Final segment | Method | Returns |
| --- | --- | --- |
| `/ack` | `ack(WorkAckParams)` | `BetaSelfHostedWork` |
| `/heartbeat` | `heartbeat(WorkHeartbeatParams)` | `BetaSelfHostedWorkHeartbeatResponse` |
| `/stop` | `stop(WorkStopParams)` | `BetaSelfHostedWork` |

Among these three, `heartbeat` is the one that returns a dedicated response type instead of the work item type.